"World-class attorneys with AI-native execution" is the combination that one law firm in the Claude marketplace claims for itself. The phrase is the firm's own description of how it works, given on the page for its Claude connector, which handles contract review by attorneys. The law firm that describes itself this way is General Legal.